**Q: When text collides on a slide, I'd guess fsi-strip-profile shrinks the font before it cuts any wording. Is that the order?**

That is the order. When any overlap or cutoff turns up in a rendered slide, the fsi-strip-profile skill in Anthropic's investment-banking plugin (anthropics/financial-services) tells Claude to fix it immediately, using three strategies in sequence. The first is to reduce the font size by 1-2pt. The second is to shorten the text by abbreviating or removing less critical information. The third is to adjust element positions or container sizes. Claude must then re-render the slide and verify it again, and it is not to proceed until all text fits cleanly.